**Keeping personal Claude Code preferences out of the repo**

A developer may have individual preferences for how Claude Code works that shouldn't end up in the repository. The project instruction file, `CLAUDE.md`, is the wrong home for them. They go in a separate file that Git ignores, which requires one entry in `.gitignore`:

```text
CLAUDE.local.md
```

That entry is the name of the personal file: preferences written in `CLAUDE.local.md` stay out of the repo once the ignore line is in place.